**My remote MCP tool keeps failing at about the one-minute mark in Claude Code, even though I understood the tool timeout to be many hours. What's going on?**

A second timer is involved. For an HTTP, SSE, or claude.ai connector server, every individual request times out after 60 seconds by default, separately from the overall tool-execution timeout of about 28 hours. To lift that per-request limit, set `MCP_TOOL_TIMEOUT`, or the server's `timeout` field in `.mcp.json`, to a value above 60000 milliseconds.

Going lower works differently. A value under that mark shortens the overall tool-execution timeout, while the per-request limit stays at 60 seconds. Servers connected over stdio or WebSocket have no per-request timer at all.

```bash
export MCP_TOOL_TIMEOUT="180000"
claude
```